**Q: How do I start the siege skill from the math-proof plugin, and what do I do if a run stops partway?**

In Claude Code, the siege skill of the math-proof plugin is invoked with optional settings first and the problem after them:

```
/math-proof:siege [NAME=value …] <problem statement, or the path of a file holding it>
```

You can type the problem out in full or point to a file that contains it. To resume a stopped run, give its original line again in the same directory. If you send the command with neither a readable problem file nor any problem text, the skill tells Claude to say so, show this usage, mention how resuming works, and stop.